**A curl command for listing group members**

*Question:* Could someone paste a curl command for pulling a compliance group's members from the Claude API? I keep second-guessing where the key goes.

*Answer:* The example request for the List Compliance Group Members endpoint authenticates with a bearer token, which means the key follows the word `Bearer` in an `Authorization` header:

```bash
curl https://api.anthropic.com/v1/compliance/groups/$GROUP_ID/members \
    -H 'anthropic-version: 2026-10-21' \
    -H "Authorization: Bearer $ANTHROPIC_COMPLIANCE_API_KEY"
```

Set two shell variables before running it. `GROUP_ID` holds the group's tagged ID, such as `rbac_group_abc123`, and `ANTHROPIC_COMPLIANCE_API_KEY` holds the key. The `Authorization` header is in double quotes so that the shell expands the variable. The other header, `anthropic-version`, is set to `2026-10-21`.